At a marketing agency on the Claude Team plan, one engineer writes all the automation while nine colleagues never touch a script. The manager proposes collecting everyone's unused monthly allowance into one pot for the engineer.

Claude plans don't allow this. The allowance is the monthly Agent SDK credit, which covers Claude Agent SDK usage starting June 15, 2026, and it is per-user. A credit belongs to an individual account, and each eligible Team or Enterprise user claims their own. It can't be pooled, transferred, or shared across teammates or across the organization, so the engineer has only the credit for her own seat: $20 on a Team Standard seat or $100 on a Team Premium seat. For shared production automation, the agency should use Claude Platform with an API key and pay-as-you-go billing.